**If I start Claude Code in a subdirectory of my repo, which `settings.local.json` does it use?**

The one at the root of the git repository. Claude Code loads `.claude/settings.local.json` from the repository root even when the session starts deeper in the tree. That differs from `.claude/settings.json`, whose hooks and other keys load from the current working directory's `.claude/` folder without looking in parent directories.

The rule has exceptions. In some cases Claude Code doesn't use the repository root, and Windows is one of them. If you work on Windows, don't assume that the root-level local file is the one being read when you launch from a subdirectory.